A public library's catalog assistant is used by dozens of patrons a day. When Anthropic flags a message, the developer's report template has a required "written by" box, and the first attempt fills it from whatever sender Anthropic returns. One record crashes the template because the sender is empty.

A message read in the beta Safety Cases API has a single `actor` field. Anthropic records no more than one sender per message, and sometimes none:

```json
"actor": null
```

The template has to allow that value. It also shouldn't treat a filled `actor` as the author. The field gives the sender that Anthropic recorded, and the way to find the person who actually wrote the prompt is the library's own logs. The developer can relabel the box "recorded sender" and fill "written by" from those logs.